**Lab notebook: getting advisor output I can read**

*Goal.* While tuning an agent, I want to read what the advisor says. The Claude API advisor tool lets an executor model, which does the task, consult a more capable advisor model during generation.

*Setup.* I am using the Python SDK. The tool is in beta on the Claude API, Claude Platform on AWS, and Claude Models on Google Cloud (Anthropic managed), so the call goes through `client.beta.messages.create` with `advisor-tool-2026-03-01` in `betas`.

*First configuration.* The executor is `claude-sonnet-5`, set in the top-level `model` argument. The advisor is `claude-opus-5-6`, set in the tool's own `model` field. Advice shows up in an `advisor_tool_result` block within the response's `content`, which the C# and Go SDKs call `Content`. This advisor returns encrypted advice, though. The executor can use it, but my application has no way to read it. That is how `claude-opus-5-6` behaves as an advisor and is not a bug in my code.

*Second configuration.* To read the advice, the advisor should be `claude-opus-4-8`. Only the tool's `model` value changes:

```python
client = anthropic.Anthropic()

response = client.beta.messages.create(
    model="claude-sonnet-5",
    max_tokens=16000,
    betas=["advisor-tool-2026-03-01"],
    tools=[
        {
            "type": "advisor_20260301",
            "name": "advisor",
            "model": "claude-opus-4-8",
        }
    ],
    messages=[
        {
            "role": "user",
            "content": "Build a concurrent worker pool in Go with graceful shutdown. Keep it brief.",
        }
    ],
)

print(response)
```

*Reminder for later.* The two `model` fields are easy to confuse. Editing the outer one swaps the executor, and editing the one inside `tools` swaps the advisor.